A sales manager named Tobias is preparing a quote, and the buyer wants to know roughly how much tax will be added. If the deal closes, Tobias also needs the sale recorded, and later he will want to look it up. His company uses Anrok for tax data and has connected it to Claude.

The Anrok plugin in the Claude marketplace has four transaction tools:

```
estimate_transaction_tax
create_or_update_transaction
get_transaction
get_transaction_summary
```

The names line up with the stages of his deal. `estimate_transaction_tax` is the one for the buyer's question about tax. `create_or_update_transaction` is a single tool whose name covers both making a new transaction and changing one. `get_transaction` and `get_transaction_summary` are the reading tools, one for a transaction and one for a summary. Creating a transaction is among the actions that the plugin's listing names explicitly.